An overnight news-digest job in Go lets Claude gather stories from the web. It re-sends the conversation whenever a reply comes back unfinished, and the developer worries that nothing limits how long an unattended run could repeat this.

A counter solves it. On the Claude Messages API, the `pause_turn` stop reason means that a server-side tool, such as web search, hit its iteration limit, and the loop re-sends to continue. The sample manual tool loop for the Anthropic Go SDK caps consecutive resumes at 5:

```go
pauses := 0
for {
    // call client.Messages.New, then append resp.ToParam() to messages
    if resp.StopReason == anthropic.StopReasonPauseTurn {
        pauses++
        if pauses > 5 {
            log.Fatal("turn still paused after 5 resumes")
        }
        continue
    }
    pauses = 0
    // handle other stop reasons
}
```

A turn still paused after five resumes makes the program fail. Any other stop reason resets `pauses` to 0, so only back-to-back pauses count toward the cap.